Claude for Legal artifacts, the interactive tools in Anthropic's legal gallery, work best when connected to the systems legal teams already use, Anthropic says. Legal professionals can ask Claude to tailor an artifact to their team and can use connectors to bring in playbooks or research sources, so nobody has to upload documents manually. As of October 28, 2026, Anthropic had added more than 60 legal connectors since launching Claude for Legal, among them Bloomberg Law, Filevine, Ivo, Legora, and Patlytics.